Inviting people, replacing the IP allowlist and changing an external key are powerful moves in a Claude Console organization: they alter access, can weaken protections or affect stored data. The Admin API labels such requests sensitive actions and, by default, doesn't accept API keys for them. It expects a credential with a short life, so that a leak does limited harm. That credential is an access token with the `org:admin` scope. An admin can turn on an exception for API keys, but then a leaked key can perform these actions too.